**Before and after: pointing Python Claude API code at Google Cloud**

Consider a Python script that builds its client with `Anthropic()` and calls `claude-sonnet-5-6`. Its owner wants to run it on Claude Models on Google Cloud (Anthropic managed), where Anthropic operates the API behind a Google Cloud project.

The install gains an extra:

```
pip install -U "anthropic[google_cloud]"
```

The constructor changes to the platform's beta client:

```python
from anthropic import AnthropicGoogleCloud

client = AnthropicGoogleCloud()
client.messages.create(...)
```

**What carries over.** The client is called just as `Anthropic()` was, including beta methods under `client.beta.sessions.*`, as far as the platform's feature limits allow. Request bodies, streaming and responses match the Claude API, and so do the `anthropic-version` and `anthropic-beta` headers. The model ID stays `claude-sonnet-5-6`, with no prefix and no `@` date separator.

**What differs.** The URL is not the Claude API's. Requests now go to the host `claude.googleapis.com`, and authentication uses Google credentials.

**The other Google route.** Had the owner picked `AnthropicVertex`, the script would be talking to Claude on Vertex AI, also called Claude Models on Google Cloud (Google managed). Google operates that service, and its endpoints, request format and feature set are its own. A glance at the traffic separates the two cases, since Vertex AI requests use a host containing `aiplatform`, for example `aiplatform.googleapis.com`.